**I keep hearing that AI mostly helps defenders patch faster. Does Anthropic think attackers get a speedup as well?**

Yes, Anthropic says both sides speed up. In its May 27, 2026 article "Zero Trust for AI agents," the company wrote that frontier AI models are compressing the timeline between vulnerability and exploit from months to hours. Defenders who adopt these tools do find and fix bugs faster. Attackers gain too, in two ways that Anthropic names: by adopting the same tools themselves, or simply by waiting for defenders to ship patches and then reverse-engineering those patches into exploits.